**Q: I filed a bug on a Tier 1 MCP SDK. The triage window is 2 business days, so shouldn't it be fixed by now?**

That window doesn't cover the fix. In the Model Context Protocol (MCP) SDK tier requirements, issue triage means labeling an issue and determining whether it is valid, not resolving it. The resolution deadline, 7 days at Tier 1 and two weeks at Tier 2, applies to critical bugs, and a critical bug is specifically an issue labeled `P0`. That label is for a security vulnerability with a CVSS score of 7.0 or higher, or a core functionality failure that prevents basic MCP operations: connection establishment, message exchange, or use of tools, resources and prompts.